Nobody at a regional brewery group has ever called the Claude API directly. Its only contact with Claude is an inventory assistant from a software vendor, which has now sent a link for applying to Anthropic. The developer holding it has no company organization to sign in to.

The link opens Anthropic's Verification Portal, where the application for Enterprise Frontier Safeguards (EFS, in beta) takes four steps:

1. Open the link and sign in to the company's organization. With none, create one and select **Company or organization**.
2. Click **Link profile**, which links the organization to the user profile at the vendor.
3. Open **Enterprise Frontier Safeguards** among the offered programs and start the application.
4. Follow the prompts, selecting **From a platform's link** if asked how the company is applying.

An individual account can't apply. The applicant needs the Organization Admin role and a work email on the company's domain.